An IT lead at a manufacturer, Gareth, is rolling Claude out to staff. His company already tags some documents and messages with labels, and he wants the drafts of an unannounced product kept out of Claude's answers. His first idea is to email everyone a list of folders not to ask about.

The Microsoft 365 connector offers an organization-level control that doesn't rely on memory. For work or school accounts, an organization can block files and email by sensitivity label, so the label on an item decides whether it is blocked. This covers both kinds of content Gareth is thinking about, documents and mail. It works alongside the connector's basic limit, delegated access, under which Claude can read or change only what each person's Microsoft 365 account can already read or change.